A long-running Ruby process that relies on a stored sign-in can outlive its credentials. From the moment the access token expires, its Claude API requests are met with an authentication error, since token renewal is not something the Anthropic Ruby SDK performs. The token affected by this limitation is the one saved when you sign in with `ant auth login`.